With many procedures written for his merchant assistant, a developer named Olu fears the system prompt will swell if every one is pasted in, and he also needs them to work however the agent is hosted.

The reference agents in anthropics/commerce-agents keep skill bodies out of the prompt. A skill is a directory with a `SKILL.md` file, and the static prompt carries only the index of skills, produced by `SkillRegistry.index_block` and sorted by name. The `load_skill` tool returns one body, through `_load_skill` in `commerce_common/execution.py`. On the Agent SDK, `ensure_project_skills` links the same directories into `.claude/skills/`, and `SKILL_TOOL_ADAPTER` points the model at the SDK's `Skill` tool; both are in `commerce_common/agent_sdk.py`. The hosted manifests list the directories under `skills[]` in `agent.yaml`. Olu maintains one set of directories for all of these.